Suppose a C# service holds a generated PDF in a stream and wants the Claude Files API to receive it as `report.pdf` with the type `application/pdf`. The Anthropic C# SDK (12.41.0 or later, `client.Files`, no beta header) would accept the bare `Stream`, or a `byte[]`, through an implicit conversion. To supply the name and type, the service builds the wrapper object itself, a `BinaryContent`, and sets its three properties.

```csharp
FileMetadata meta = await client.Files.Upload(new FileUploadParams
{
    File = new BinaryContent
    {
        Stream = pdfStream, // a System.IO.Stream
        FileName = "report.pdf",
        ContentType = new("application/pdf"),
    },
});
```